**`cache_control`: request argument or block key**

`cache_control` is the setting for prompt caching in the Claude API, and the Python SDK accepts it at two levels. Passed as a top-level argument of `client.messages.create`, it turns on automatic caching, which is the recommended approach. Written as a key inside one content block, it gives manual caching of that block. Its basic value, `{"type": "ephemeral"}`, is identical at both levels.

```python
# Automatic: top-level argument
client.messages.create(
    model="claude-opus-5-6",
    max_tokens=16000,
    cache_control={"type": "ephemeral"},
    system="You are an expert on this large document...",
    messages=[{"role": "user", "content": "Summarize the key points"}]
)

# Manual: key inside a content block
block = {
    "type": "text",
    "text": "You are an expert on this large document...",
    "cache_control": {"type": "ephemeral"}
}
```